The integration-management skill in Anthropic's corporate-legal plugin is a tracker for the legal side of post-closing M&A integration, and it states that it does not manage business integration workstreams. Those it names are IT, HR, finance and real estate. Its role there is narrower: it tracks legal's touchpoints in each workstream and flags when legal input is needed. Ownership remains with the business function.